Partway through a Claude Code session you may spot a rule worth keeping, such as "we use X, not Y." You can save it on the spot in one of two ways. Tell Claude to "remember" the rule and it will add the line to whichever `CLAUDE.md` instruction file is appropriate. If you would rather write the wording into the file yourself, open it with the `/memory` command.